**Misclicks on Claude Opus 4.6: turn `effort` all the way up?**

*Our agent occasionally hits the wrong menu item. A teammate says the highest effort level always fixes that sort of thing.*

Skip `max` here. With the `computer_20251124` computer use tool on Claude Opus 4.6 and Claude Sonnet 4.6, Anthropic's internal benchmarking found that an `effort` of `max` adds token cost without improving accuracy on UI tasks. The suggested default for those two models is `medium`, which has the best accuracy-to-cost ratio. Both models reach computer use on the Claude API only through `computer_20251124`, which requires a beta header.

For the misclicks, work on the prompt. Placing the instruction text before the screenshot image in the user turn improves click accuracy, and you can prompt for keyboard shortcuts when elements such as dropdowns prove tricky.